**Q: I set up CIMD for my remote MCP server, but Claude still registers itself dynamically. What decides which method it picks?**

A: Your authorization server metadata decides. Claude supports two of these OAuth 2.0 methods by default: a Client ID Metadata Document (CIMD, type `oauth_cimd`) and Dynamic Client Registration (DCR, type `oauth_dcr`, defined in RFC 7591). Normally Claude chooses CIMD only when the metadata advertises both of the CIMD values that Claude requires. If either one is missing, it falls back to DCR. Seeing dynamic registration therefore suggests that your metadata advertises only one of the two values, or neither, so check it for both.